**When `0` does not mean off in Claude Code**

Assigning `0` normally disables a toggle in Claude Code, but for four environment variables it does the opposite and enables the behavior, because `0` is a non-empty value and presence is all that gets checked. Turning one of these off takes either removing the variable or giving it an empty value. The four presence-only variables are `DISABLE_ERROR_REPORTING`, `DISABLE_TELEMETRY`, `CLAUDE_CODE_TMUX_TRUECOLOR`, and `CLAUDE_CODE_DISABLE_NONESSENTIAL_TRAFFIC`.

```bash
export DISABLE_ERROR_REPORTING=""   # empty value: behavior is off
```